A school principal gets copied on dozens of messages a day. Some come from parents waiting for an answer, and many are updates that she only needs to know about. Her trouble is telling the two apart before an important question gets buried.

Superhuman Mail, an email and calendar plugin for Gmail and Outlook in the Claude marketplace, has a feature for this called Auto Labels. According to the plugin's listing, Auto Labels "Separates what needs a reply from what is FYI." FYI here means mail sent for information only. With that split, a parent's question belongs with the mail that needs her reply, and a routine update belongs on the FYI side. Auto Labels is one of three features the listing names for staying on top of email, alongside Auto Drafts and Auto Archive.